**Changing instructions or tools on Claude Sonnet 5**

Claude Sonnet 5 lacks mid-conversation system messages, the appended `{"role": "system"}` messages that let supporting models take new instructions or tool definitions while the cached prefix keeps matching. Developers using it have two options. They can migrate to a model that supports the feature. They can also edit the system prompt or tools directly, which invalidates the prompt cache from that level on, following the order `tools` → `system` → `messages`.